Diagnosing a bottleneck in an application running in Chrome is a task Claude can approach by recording performance traces and memory snapshots. For the same kind of work it can run a Lighthouse audit and obtain performance insights, described as actionable, that include CrUX field data. These abilities, and that description, come from the Claude marketplace listing for Chrome DevTools MCP, the plugin titled Chrome DevTools.